**The webhook retry model in MCP Events**

The delivery model of SEP-3415 (MCP Events Extension, 2026-10-05) treats every webhook event on its own. When the endpoint answers with a non-`2xx` status, the MCP server retries that event with exponential backoff, independently of the others. Concurrent deliveries and retries can therefore reach the receiver out of order. The receiver discards retried deliveries by their `webhook-id` header and, if sequence matters to it, orders events by the `timestamp` field. The statuses `410` and `413` are exceptions that are not retried.